A tabletop-game assistant reuses one large rulebook across thousands of chats, and its developer's cost spreadsheet multiplies every model's input price by 0.1 for the reused text. That formula overstates the cost for several models. With prompt caching, reading stored prompt content is billed as a share of the base input price, and the share depends on the model.

Cache reads cost 2.5% of base input on Claude Fable 5.2, Claude Mythos 5.2, Claude Fable 5.1 and Claude Mythos 5.1. They cost 5% on Claude Opus 5.6, Claude Opus 5.5, Claude Sonnet 5.6 and Claude Sonnet 5.5. Other models, such as Claude Opus 4.5, are at 10%. Per million tokens, that works out to $0.50 on Claude Opus 4.5 and $0.20 on Claude Opus 5.6, so the spreadsheet needs a rate column for each model.